Six failing cases remain unexplained after a developer sorts the eval failures of a Claude-powered catering-quote assistant. The needed facts were present and the model reached them. The grader's verdicts look fair, nothing errored, and the cases fail the same way on every run. He considers filing them under missing content so that the tally is complete.

When a loop stalls, the Claude API hill-climbing workflow (`/claude-api hillclimb`) sorts failures into five root-cause buckets: artifact gap, grader disagreement, harness / infra, structural and variance. It does not require every failure to fit one. A failure that matches none of them carries information of its own: the artifact being tuned may not be the bottleneck for that slice of cases. The workflow's response is to offer a change of target, so the six catering cases stay unbucketed and prompt that decision.